Before installing anything, freelance social media manager Mei Lin likes to write down exactly what comes in the box. A florist client has asked her to evaluate a Claude add-on for local marketing, and she wants the list of its skills.

The Windsor.ai for Local Business plugin in the Claude marketplace includes six skills:

- `facebook-organic`
- `google-business-profile`
- `instagram`
- `linkedin-pages`
- `local-business-get-started`
- `local-business-insights`

Four of the six are tied to a platform: organic Facebook Pages, Google Business Profile, organic Instagram and organic LinkedIn company pages. The other two cover stages of the work. `local-business-get-started` handles setup and gets to a first answer, and `local-business-insights` reports on local businesses and multi-location brands. For the florist, Mei Lin would begin with `local-business-get-started`.